# Decision guide: auto mode and permission prompts in Claude Code 2.1.319

Claude Code, Anthropic's agentic coding tool, has an auto mode in which tool calls are checked either by a server-side check or by a built-in classifier. Version 2.1.319 changed which check applies in some setups. These questions sort out the cases.

**Is the session on Bedrock, Vertex or Foundry?** The change to auto mode with telemetry or feature flags off left these three providers as they were.

**Are telemetry or feature flags off on another setup, including behind an LLM gateway?** From 2.1.319, a call that the server can't check is asked about or denied. Claude Code does not fall back to the built-in classifier. To keep using the classifier, set:

```bash
CLAUDE_CODE_AUTO_MODE_SERVER=0
```

**Do you want the server-side check behind an LLM gateway while `CLAUDE_CODE_DISABLE_EXPERIMENTAL_BETAS` is set?** This value turns the check on even in that case:

```bash
CLAUDE_CODE_AUTO_MODE_SERVER=1
```

One condition applies. If managed settings are what set `CLAUDE_CODE_DISABLE_EXPERIMENTAL_BETAS`, the managed settings must set the `1` too.

**Do you want feature flags off but telemetry left on?** The same release added the `CLAUDE_CODE_DISABLE_FEATURE_FLAGS` environment variable. It stops feature-flag fetching without turning off telemetry, and every flag then takes its built-in default. Feature flags being off is one of the conditions in the second question, so review that answer before using the variable.

**Should a session never sit waiting on a prompt?** Version 2.1.319 also added the `permissions.denyInsteadOfPrompting` setting. Under it, a tool call that would wait on a permission prompt is denied and the turn continues. The setting covers terminal sessions, subagents and teammates.